Years of experience, specific skills and credentials count as hard requirements and are recorded as must-have qualifications, while anything merely preferred is recorded separately as nice-to-have. For the day-to-day job, Claude gathers three to five things the new hire will own and files them under key responsibilities. These definitions come from the role intake, the opening information-gathering phase of the job-post-builder skill in Anthropic's Small Business plugin.